**Self-test: name the Claude Compliance API integration**

The Claude Compliance API is available to Claude Enterprise plans and Claude Platform customers, and security vendors build integrations on it. Read each clue, name the vendor, and check the answer.

**1. It normalizes Claude data together with data from 200+ other applications.**
Obsidian Security does this. It extracts posture and activity, and enterprise customers use the normalized result for continuous governance, drift detection, and identifying and investigating potential threats.

**2. Its product is called AI-DR.**
The vendor is Noma Security, and AI-DR stands for AI Detection and Response. Security teams get continuous visibility into Claude Enterprise usage, with behavioral context for detections of risky prompts, policy violations, and sensitive-data exposure.

**3. It studies how engineering teams work with Claude.**
Pi Security examines delegated tasks, workflows, and the points where security-relevant decisions are made. That understanding shapes its agentic application security guidance so risk is caught earlier in the software development lifecycle (SDLC).

**4. It discovers Claude usage, ties it to user identities, and classifies data in chats and files.**
This describes MIND from Mind Security Inc. Teams use it to detect data risk in Claude alongside their SaaS, endpoint, and GenAI activity.

**5. One of its stated purposes is guiding users toward safer AI usage.**
Palo Alto Networks includes that aim in its integration. Organizations also use it to see what data is shared with Claude, to detect sensitive content and policy violations, and to identify threats and anomalous behavior.